No agent change takes effect without approval, because such changes pass through a gated lane. A new agent faces the same gate: it lives as code in the repository, and engineers approve it via a pull request that has to pass CI. Before any production deploy, agents must test the release. What an agent learns is the more fluid part, as its memory shifts during work. Alongside human review of merges and automated checks of each pull request against the spec, these controls make up etoro's process for code and Claude Code agents.